An analyst has five years of a retailer's financials and must write the headlines for a slide about how the business has grown. She wants phrasing that bankers commonly prefer.

For growth narratives, the IB Terminology Reference lists three preferred patterns. This investment banking (IB) wording guide is part of the ib-check-deck skill in the pitch-agent plugin of Anthropic's anthropics/financial-services repository. The patterns are "Demonstrated track record of X% revenue CAGR", "Consistent margin expansion over [period]" and "Proven ability to generate organic growth". CAGR is compound annual growth rate. The first two are templates with a blank to fill: the analyst puts the retailer's growth rate in place of X and the time span in place of [period]. The third has no placeholder and is used as written.